**Q: Why does the MCP release plan use eight-month cycles when releases come out every six months? The numbers don't seem to match.**

They match because the cycles overlap. SEP-3398 (Release Cycle Updates) is a Model Context Protocol Process proposal created 2026-09-17 and accepted 2026-10-14. It schedules specification releases every six months, generally on the last Tuesday of March and September, so that implementers get a regular planning horizon. Each release's cycle starts eight months before its target date, and successive cycles share two months. During that overlap, one release goes through stabilization while roadmap planning for the following release is underway, so a release can finish while the priorities for the next one are prepared.